**Q: Team database server for everyone, one experimental server just for me. Where does each go in Claude Code?**

They go in different files. Model Context Protocol (MCP) servers give Claude access to external tools such as databases, APIs and browsers. The project's `.mcp.json` file holds the project-scoped MCP servers that your whole team uses, so the shared database server belongs there. Personal servers that you want to keep to yourself go in `~/.claude.json` in your home directory, which is the place for your experimental one. In interactive sessions, a server listed in `.mcp.json` loads at the start of the session once you have approved it.